The value `managed-agents-2026-04-01` is what the example calls put in the `anthropic-beta` header when archiving a credential stored in a vault, and `2026-10-21` is what they put in `anthropic-version`. The two dates differ, so each value has to go with its own header name. These examples are for the Claude API's Archive a Credential endpoint (`POST /v1/vaults/{vault_id}/credentials/{credential_id}/archive`), which is a beta endpoint.

```
anthropic-beta: managed-agents-2026-04-01
anthropic-version: 2026-10-21
```